**A 6-page memo and a 200-page handbook**

Sending a long handbook to Claude generally uses more tokens than sending a short memo, because both the page count and the volume of extracted text feed into a PDF's token total. Neither file picks up a surcharge for being a PDF. Those tokens are priced like any others under standard API pricing, which is the only pricing that applies to PDF support in the Claude API.